Suppose a group in Claude Enterprise keeps reaching its spend limit and the admin must decide whether the cap should go up or down. Asking the members what they use Claude for makes that decision an informed one. A question about time saved on key workflows yields value-per-run estimates for the Skills ROI analysis, and a question about where Claude isn't helping often reveals a connector, skill or model setting worth changing. All three questions can be asked with in-product surveys, found under Analytics > Surveys.